A Claude Code Analytics API response is a JSON object with three top-level fields. `data` is the array of usage records, `has_more` is a boolean that says whether further pages exist, and `next_page` is the pagination cursor. The example below has no further pages, and its record contents are left out for brevity.

```json
{
  "data": [],
  "has_more": false,
  "next_page": null
}
```